**Q: Back from a few days off and I mostly want to know what people need from me. Am I right that the Enterprise Search digest puts those requests at the top?**

Yes. In the digest skill of Anthropic's Enterprise Search plugin, which summarizes activity across your connected tools, Claude is told that action items should always be listed first, because they are the most actionable part of a digest. The skill counts as action items direct requests made to you, tasks assigned or due soon, questions awaiting your response and review requests. In its template they come before decisions, topic groups, mentions and updated documents:

```
## Action Items (X items)
- [ ] [Action item 1] — from [person], [source] ([date])
```